Ravi wrote an MCP client that fetches a database server's tools once and keeps the result. Users complain that after connecting to a database, the assistant still cannot see any way to run a query.

SEP-2567, the Model Context Protocol proposal created on 2026-03-11, explains the cause. In session-based MCP, `tools/list`, `resources/list` and `prompts/list` could legally return different results over a session's lifetime. Its example matches Ravi's case: a database server exposes `connect_database`, and once that tool is called, `query` and `list_tables` appear in later `tools/list` results. A copy saved before the call would be missing them. SEP-2567 counts mutable list endpoints among the two problems it addresses, and removing sessions makes list endpoints cacheable across former session boundaries. The current specification holds the binding rules.